"AI Capabilities and Limitations" is a course on Claude Academy made up of 13 lessons. The lessons run from "Intro to AI Capabilities and Limitations" at the start to "Next Steps" at the end, passing through Next Token Prediction, Knowledge, Working Memory and Steerability along the way. After the thirteenth lesson, the course outline lists a course quiz and then a completion badge.